`timeFormat` is the Claude Code setting for how times appear in the interface. It can show them on a 12-hour clock, on a 24-hour clock, in UTC, or with a strftime pattern. `timeZone` is its companion and shows interface times in a time zone other than your system's. Both keys go in any settings file: user, project, local or managed.